Sunita, an operations engineer, has an AWS access key, a secret key and a session token in her shell. She wants to check the change log of an agent's stored memories with curl and is about to write her own request-signing script.

curl can do the signing. On Claude Platform on AWS, a request to the beta List Memory Versions endpoint is authenticated with AWS SigV4, the AWS request signature:

```bash
curl https://aws-external-anthropic.$AWS_REGION.api.aws/v1/memory_stores/$MEMORY_STORE_ID/memory_versions \
    -H 'anthropic-version: 2026-10-21' \
    -H 'anthropic-beta: agent-memory-2026-07-22' \
    --aws-sigv4 "aws:amz:$AWS_REGION:aws-external-anthropic" \
    --user "$AWS_ACCESS_KEY_ID:$AWS_SECRET_ACCESS_KEY" \
    -H "x-amz-security-token: $AWS_SESSION_TOKEN" \
    -H "anthropic-workspace-id: $ANTHROPIC_AWS_WORKSPACE_ID"
```

Three lines handle authentication. `--aws-sigv4` names the region and `aws-external-anthropic`. `--user` carries the access key ID and the secret key, joined by a colon. The `x-amz-security-token` header carries the session token.